To hear automatically that a customer-owned storage bucket has failed Anthropic's daily check, or passed again after a reported failure, your Claude API organization must have organization webhooks (beta) turned on. An organization with HIPAA readiness enabled can't use them. Otherwise, one that can use customer-managed encryption keys already has them, and any other contacts its Anthropic account team. The event types to list in an endpoint's `enabled_events` are `external_storage.failed` and `external_storage.recovered`, named for the Admin API term External Storage.